Patrons of a town library ask its website assistant whether a given novel is on the shelf. The answer lives in the library's catalog database, so the developer has been pasting a nightly export of the whole catalog into each prompt, and it goes stale by noon.

Custom tools on Claude Platform fit this job. A custom tool is one that the developer defines, such as a catalog lookup. Claude does not run it. Claude asks to call the tool, the library's own code runs the lookup against the database, and that code returns the result to Claude.

On the Messages API, the developer writes this tool loop. All current models support tool use: Claude Fable 5.2, Claude Opus 5.6, Claude Sonnet 5.6 and Claude Haiku 5.5. The nightly export can be dropped, since each question triggers a fresh query.